**First step for running Claude in a GitHub workflow**

To set up the Claude Code GitHub Action for a repository, the GitHub app gets installed and an Anthropic API key gets stored as a secret on the repo. A guided flow covers both tasks, and it starts from within Claude Code itself. The person doing it must have repo admin. The slash command that launches the flow is `/install-github-app`.